A Rust program that wants Claude's reply piece by piece, as events, makes a streaming request instead of calling the non-streaming `create()`. In the Claude API Rust SDK, the method for this sits on `client.messages()` and is named `create_stream`. It receives the request's `params`, and awaiting it yields the stream. The line below also chains `accumulate()`, so that a complete message is assembled from the events.

```rust
let mut stream = client.messages().create_stream(params).accumulate().await?;
```